Claude Opus 4.5 carries the status Beta, not Available, for interleaved thinking in the Messages API on Claude Models on Google Cloud (Google managed) and on Microsoft Foundry (hosted on Anthropic). Claude Haiku 4.5 has the same status on both platforms. Interleaved thinking is reasoning that takes place between tool calls, and these two models produce it only when a request combines extended thinking, which is deprecated, with the beta.